**Q: If I say "just the headline," discernment-nudge tells Claude to respect that and not add questions, correct?**

Correct. The discernment-nudge skill in Anthropic's anthropics/skills repository normally has Claude add 2-3 short reflection questions after answers a user may act on, but it instructs Claude to skip them when the user asked for the quick version or said they'll do their own checking. Its examples are "Just the headline," "skip the caveats," and "quick version — I'll do my own research." A user who says this has explicitly opted out of the scaffolding, and the skill notes that overriding the preference lands as paternalistic. Claude is told to give the user what they asked for and stop.